**I added `CLAUDE_CODE_PROCESS_WRAPPER` to my settings file, but Claude Code's background sessions still skip our corporate launcher. Did I get the path wrong?**

Possibly not. The background service and any open `claude` sessions read that variable once, at startup, so anything already running keeps launching unwrapped processes until it restarts. Stop the on-demand service first:

```bash
claude daemon stop --any
```

The next command that needs the service, such as `claude agents`, starts a new one through your launcher. After that, restart each open `claude` session too.

If a restart changes nothing, check the version and platform: the variable needs Claude Code v2.1.208 or later, the equivalent `processWrapper` setting needs v2.1.210 or later, and Windows ignores the variable.